**The proxy looks for its key in a different header**

Renée, a platform engineer at a game studio, generated a team key in her in-house proxy and entered it in the desktop app. Every request is rejected. The proxy reads the key from an `x-api-key` header and ignores `Authorization`.

Two keys matter in Claude Desktop on third-party (3P) with an LLM gateway. `inferenceGatewayApiKey` (a string, since version 1.2581.0) holds the API key for the configured inference gateway. `inferenceGatewayAuthScheme` (since version 1.3036.0) decides how the gateway credential travels on the wire. Its default, `bearer`, sends the credential as `Authorization: Bearer`, which explains the rejections. The other value, `x-api-key`, sends it in an `x-api-key` header:

```
inferenceGatewayApiKey: "<team key>"
inferenceGatewayAuthScheme: "x-api-key"
```

A gateway that expects a Bearer credential needs no scheme setting, since `bearer` is the default.